After several rounds of cutting a Claude-powered app's cost against an eval, a developer holds many scores and needs one to report. The one to use comes from the closing run that tests the chosen model, prompt and effort together. That run is held to the quality-band, cost-margin and mechanism gates, the same ones each single change had to pass. It is the final joint confirm, Step 5 of the search order, and its number is the headline.